Bluenote deploys AI agents, built with Claude, that automate the paperwork involved in bringing a new treatment to market. Anthropic's case study gives regulatory submissions, clinical trial reports and quality validations as examples of documentation that can take days or weeks of a researcher's time. The agents operate with guardrails and data traceability, and they highlight calls to action where human experts should contribute additional context and review.